**Comparing the two skills in the Tinysend plugin for Claude**

Alongside a Tinysend connector that connects to mcp.tinysend.com, the Tinysend plugin for Claude includes two skills, tinysend-onboarding and tinysend-newsletters. Each skill's description says what it covers and when it is meant to be used, and the two divide the work differently.

| | tinysend-onboarding | tinysend-newsletters |
|---|---|---|
| Meant for use when | the person first connects tinysend, or asks what it can do | the person asks about their newsletters |
| Existing newsletters | finds the newsletters this connection may use | reads how newsletters and issues did |
| New newsletters | offers to start one when there are none | starts a newsletter |
| Drafts | not named in its description | writes and edits them |
| Sending | says what sending does | sends an issue |
| Subscribers | not named in its description | adds, imports or removes them |

Two rows show the contrast most clearly. On sending, tinysend-onboarding tells Claude to explain what the action does, whereas sending an issue falls under tinysend-newsletters. On new newsletters, the onboarding skill's offer carries a condition: it is made when there are no newsletters for the connection to use. The newsletters skill lists starting a newsletter among its tasks with no such condition attached.

The onboarding description also speaks of newsletters that the connection "may use", so its search concerns what this particular connection is allowed to work with.